A repository that sets `CLAUDE_CODE_DISABLE_NONESSENTIAL_TRAFFIC` gets, at most, the effect of `DISABLE_TELEMETRY` when the work runs in a cloud session hosted by Anthropic. This cap is part of a wider change under which such sessions disregard more of the flag and plugin delivery settings a repository supplies. It was introduced in Claude Code 2.1.327.